**Finding out whether one SSH session is sandboxed**

An administrator who wants the sandbox state of a particular Claude Desktop SSH session can have the user read it from the **Session info** card, in the row labeled **Sandbox**. That row has a value when the organization's policy includes the sandbox. Timing matters: Claude must be done replying, and an absent row calls for sending a message and trying again once Claude has answered. The command that brings up the card, typed in the message box on Claude Desktop 2.31226.0 or later, is `/status`.